**I'm building a "show reasoning" panel for my Claude Managed Agents app. I subscribed to the session's events and I see `agent.thinking` come through, but where's the reasoning text in it?**

It isn't there. In Managed Agents, the `agent.thinking` event is a progress signal: it tells your client that the agent is thinking and does not carry the thinking content. A panel that tries to fill itself from this event has nothing to display, though the event suits a "thinking…" indicator.

The text the agent produces as output arrives in a different event, `agent.message`. Render that one in your conversation view, and treat `agent.thinking` purely as a status cue.